**Q: My Claude Opus 4.7 orchestrator farms work out to subagents and digs through our knowledge base. Which knobs should I set before the first run?**

Two of them. First, set `output_config.effort`, the Messages API control for token spending, to `xhigh`. On Claude Opus 4.7 that is the recommended starting point for coding, agentic work and exploratory tasks such as repeated tool calling, detailed web search and knowledge-base search. The API default is `high`, so you must pass `xhigh` explicitly, and you should expect meaningfully higher token usage than at `high`. Second, set a large `max_tokens`. At `xhigh` or `max`, the model needs room to think and act across subagents and tool calls. A reasonable default is to start at 64k tokens and tune from there.